`on` is the second argument a Claude Code mod test function receives from the `claude-code/testing` kit, and it registers stubs: hooks that answer in Claude Code's place. It has an ordering rule. Every `on` call must come before the test makes its first call on `$`, the object that fires events through the mod. A later `on` call throws an error such as `on("ui.render") after the test first called $`.

```typescript
import { test } from 'claude-code/testing'

test('stubs come first', async ($, on) => {
  on('tool.call', () => ({ result: 'ok' }))
  await $.tool.call({ tool: 'Bash', command: 'ls' })
})
```